The `workspaces` block of the `anthropic_beta_telemetry_destination` data source in the Anthropic Terraform provider says which of the organization's workspaces an OpenTelemetry destination covers. It is read-only and has three nested attributes: `all`, `exclude` and `include`. Coverage determines delivery, because a workspace's spans go to every enabled destination that covers it.